**Q: Can I give an older Claude model a tiny thinking budget, say 500 tokens, or set it equal to `maxTokens`? I'm on the Java SDK.**

**A:** Neither value is valid. For Claude models before 4.6, thinking is enabled with `ThinkingConfigEnabled`, and its budget has two bounds: at least 1024 tokens, and strictly less than `maxTokens`. A budget of 500 is under the minimum, and one equal to `maxTokens` is not below it.

```java
MessageCreateParams params = MessageCreateParams.builder()
    .model(olderModelId)  // String id of a pre-4.6 model
    .maxTokens(16000L)
    .thinking(ThinkingConfigEnabled.builder().budgetTokens(1024).build())
    .addUserMessage("What is 27 * 453?")
    .build();
```

Keep this Claude API pattern to older models. The budget is deprecated on Opus 4.6 and Sonnet 4.6, and it returns a 400 on Fable / Mythos 5/5.1/5.2, Opus 4.7+ and Sonnet 5+.